A busy multiagent session in Claude Managed Agents (beta) may have threads in several states, and an unfiltered list request gives you all of them whatever their status. To keep only some, name each wanted status separately in the request. For idle and running threads, the query string is `?statuses[]=running&statuses[]=idle`. The filter is the `statuses[]` parameter, supplied one time per status.